**When Quantium helps a big client adopt Claude Code, what is the work, beyond switching the tool on?**

Justin Spratt of Quantium told Anthropic that the work is helping the client redesign how it builds software with AI in the loop. The reason he gave is that clients' existing delivery cycles weren't designed for it. Spratt, who is Executive, AI Partnerships at the Australian AI and data analytics firm, said at the time that Quantium was in conversations about enterprise rollouts at scale. In his view the order matters: "Once you do that strategy work, the adoption follows."